Every person who can commit under `.claude/skills` in a session's repository can give instructions to the agent in self-hosted Claude Managed Agents, because the agent can follow the skills it finds there. One setting touches this, but it isn't a block. Turning it off stops the server from pointing the agent to the directory, while an agent that lists the files may still find a skill and act on it. The setting is `git.repository_skills` (`CMA_GIT__REPOSITORY_SKILLS`), default `true`.